A white-label tour-guide product lets each city's operator pick a model from a dropdown. A toggle beside it, "push live updates to the guide", should be greyed out for models that cannot accept background notes in the middle of a session.

Behind that toggle is the `system.message` event of Claude Managed Agents (beta), which appends system-level context for the current and later turns. The toggle can be enabled for these models:

- Claude Opus 4.8 and later
- Claude Sonnet 5.5 and later
- Claude Haiku 5.5
- Claude Fable 5, Claude Fable 5.1 and Claude Fable 5.2
- Claude Mythos 5, Claude Mythos 5.1 and Claude Mythos 5.2

Claude Sonnet 5 stays greyed out, even though Claude Fable 5 and Claude Mythos 5 are allowed. The rule should look at the agent's primary model, because that is the only one the support check considers.